**`Fast mode paused: your cloud provider refused a fast request · trying again in 30m`**

`Fast mode paused: your cloud provider refused a fast request · trying again in 30m` is a Claude Code terminal message on Google Cloud's Agent Platform and Claude Models on Google Cloud (Anthropic managed). It means that a request in fast mode, the faster and higher-priced configuration, came back with a 403 or 404 error, and the session fell back to standard speed. Run `/fast on` to retry sooner. On Agent Platform, this requires Claude Code v2.1.323 or later.